Halfway through chasing a bug in a large repository, Kofi's coding agent has read dozens of files and run the test suite many times. The window is nearly full, and he worries that the hard-won understanding of the bug will vanish along with the clutter.

Anthropic describes this coding use case for context management, the pair of features it introduced on the Claude Developer Platform on September 29, 2025. The two features divide the work. Context editing, which automatically removes stale tool calls and results near token limits, clears the old file reads and test results. The memory tool, which keeps files outside the context window, preserves debugging insights and architectural decisions.

According to Anthropic, the combination enables agents to work on large codebases without losing progress. Kofi's outdated test output can go while the diagnosis stays in a memory file.